**My background eval died at around the half-hour mark. Why?**

Check whether the `Bash` call set a `timeout`. A command launched with `run_in_background: true` and no `timeout` may be stopped after 30 minutes. That matters in `/claude-api hillclimb`, the loop that re-runs a fixed eval against a Claude-powered app after each change, because one eval run can last hours. Give the background call an explicit `timeout` long enough to cover the whole run. The value is in milliseconds and is normally at most 7200000 ms, which is two hours. If the runner is still stopped at its limit, launch the same command again, and it resumes.